The Justworks Official MCP Server, listed in the Claude marketplace, gives HR admins access to member rosters from a connected Justworks account. Among its tools, the named operations it offers to Claude, those for members include:

```
list_members
get_member_by_id
invite_member
list_custom_field_values_by_member_id
```

Alongside these, the server also offers a tool named `list_health_enrollments`.